**The status code alone won't identify a budget problem**

Code that branches only on HTTP status cannot tell spend-cap failures apart in Claude Managed Agents (beta), because each of them returns 400. The cause has to come from the request and the error message. Was new work sent to a session at or over its cap? Was the cap no higher than the list cost already consumed? Did the session lack a budget, or have it removed earlier? Was `amount` or `currency` invalid? Did the create call involve a model without a public list price? Those five conditions make up the session budget rejections.